**Q: Do I need to install CREparser Lease Abstraction too if I want leases abstracted with CREparser Deal Review?**

No. Lease abstraction is already part of CREparser Deal Review, the commercial real estate plugin in the Claude marketplace. Its listing says so directly: it "Includes lease abstraction, so CREparser Lease Abstraction is not needed alongside it." The plugin's deal-review component lists abstracting leases and loan agreements among its tasks, next to reviewing rent rolls and tying them out against leases. If you have Deal Review, adding CREparser Lease Abstraction as well is unnecessary for getting leases abstracted.